A plain string of 64 lowercase hexadecimal characters, with no label and no colons, is what the certificate authority (CA) fingerprint commands for MCP tunnels in Claude Enterprise print on release 3.0.0 or later. The raw fingerprint from `openssl` needs three edits to reach that form, as in this command for an install with your own server certificate:

```bash
openssl x509 -in ca.crt -noout -fingerprint -sha256 | cut -d= -f2 | tr -d : | tr A-F a-f
```

The Helm and Docker Compose variants make those edits with the identical trailing filter, `cut -d= -f2 | tr -d : | tr A-F a-f`.